`agents.update` in Claude Managed Agents (beta) replaces the `model` object as a whole instead of merging it with the stored one. Sending `model` without `inference_geo` therefore clears the agent's geography pin. Python SDK (`anthropic>=0.121.0`), with an existing `agent_id`:

```python
import anthropic

client = anthropic.Anthropic()
BETAS = ["managed-agents-2026-04-01"]
MODEL = "claude-sonnet-5-5"

# clears the pin
client.beta.agents.update(agent_id, model={"id": MODEL}, betas=BETAS)
# sets the pin to "us"
client.beta.agents.update(agent_id, model={"id": MODEL, "inference_geo": "us"}, betas=BETAS)
```

Restate `inference_geo` whenever the model id changes and the geography should stay.